**I'm on PHP and expected a `_request_id` on the Claude response object like my Python friends have. Is my SDK missing something?**

Nothing is missing; the PHP SDK reaches the ID another way. The C#, Go, Java and PHP Anthropic SDKs expose a successful call's request ID through raw-response accessors, which also give you headers such as `anthropic-organization-id` and `anthropic-workspace-id`. When the API returns an error response, you read the ID from the SDK error.

| SDK | Raw-response accessor | ID on an SDK error |
| --- | --- | --- |
| C# | `WithRawResponse` | `RequestID` |
| Go | `option.WithResponseInto()` | `RequestID` |
| Java | `.withRawResponse()` | `requestId()` |
| PHP | `->raw` | `getRequestID()` |

In your case, use `->raw` for calls that succeed and `getRequestID()` on errors.